An organization on Claude Platform on AWS may find the Compliance API switched on while none of its workspaces has any new safeguards active. That is the expected state right after getting access to Enterprise Frontier Safeguards, a beta feature that is enabled for workspaces in a separate step. Reversing the access grant is not self-service, so a removal request goes to the Anthropic account team.